**Q: A customer asked us for both zero data retention and Enterprise Frontier Safeguards. I figured the enrollment-link process would onboard them to both. Right?**

A: Only partly. On Claude Platform, that customer gets zero data retention (ZDR) through the path where end customers apply to Anthropic, but onboarding them to Enterprise Frontier Safeguards follows a separate process. A few other situations also branch off. If you check and mark end customers' eligibility yourself, you follow a different route from the application path. If your end users can't direct or prompt the model, or if you use a cloud platform, Anthropic has separate guidance for each case that you should read before starting.